A head of legal at a shipping company wants every contract judged by her department's own negotiating rules, including when a term must go to someone senior. In Anthropic's Legal Productivity Plugin those rules form the playbook, written in `legal.local.md`, which the README calls the heart of the contract review system. It defines standard positions (preferred contract terms), acceptable ranges (what can be agreed without escalation) and escalation triggers (terms that require senior review or outside counsel). The sample playbook shows all three:

```markdown
### Limitation of Liability
- Standard position: Mutual cap at 12 months of fees paid/payable
- Acceptable range: 6-24 months of fees
- Escalation trigger: Uncapped liability, consequential damages inclusion
```

In Cowork she saves the file in any shared folder; in Claude Code it goes in the project's `.claude/` directory. The default examples reflect U.S. positions and must be customized for other legal systems.